Suppose a document Q&A app caches a long prompt, asks Claude to think, and returns citations in its answers. Each of those capabilities carries over to Amazon Bedrock: prompt caching, thinking, and citations are supported, and so are structured outputs. Resumable Messages is also offered, though only in beta. The product that provides them is Claude in Amazon Bedrock, whose `bedrock-mantle` endpoint exposes the Messages API under the path `/anthropic/v1/messages`.